**`@tool` handlers are async**

An `@tool` handler, the Python function that runs when a Claude Agent SDK agent calls a custom tool, is declared with `async def`. Code inside it should not block the event loop. When the handler calls an HTTP API, use an async client such as `httpx.AsyncClient` and await the request. The `requests` library is the wrong choice in this position.

```python
async def search_knowledge_base(args: dict) -> dict:
    async with httpx.AsyncClient() as client:
        resp = await client.get(...)
```